**Skills over MCP**

Skills over MCP is an official Model Context Protocol (MCP) extension for discovering and reading Agent Skills from MCP servers. With it, clients discover workflow instructions and read supporting files through MCP resources. The extension is kept in the `modelcontextprotocol/ext-skills` repository. It is at the Beta stage, and its destination, which would be either Stable or Core, has not yet been stated.